**How modernize-assess names the operational risk**

The modernize-assess command, part of the code-modernization plugin in Anthropic's claude-plugins-official repository, splits a legacy system into functional domains. When production telemetry is available, each domain is tagged with its p99/p50 variance, meaning how far the 99th-percentile runtime sits from the median runtime. The command then instructs Claude to single out the domain with the highest variance and call it the system's operational risk. This happens in the optional production runtime overlay step, so it depends on telemetry existing.